If several parallel requests to the Claude API open with one long shared document and none of them reads it from cache, the cause is timing. An entry in the prompt cache becomes available only when the first response has begun, and requests fired together all arrive before that point. This affects subagents, the separate requests a main agent sends for independent pieces of a task. Staggering the launch solves it: dispatch a single subagent, wait for its reply to start streaming, then release the rest. The alternative is to populate the cache ahead of time, which is called pre-warming.